Six steps lead from a vendor's name to a finished agreement status report. In order, they are identifying the vendor, searching connected systems, compiling agreement status, analyzing gaps in coverage, generating the report, and handling missing sources (systems that are not connected). This sequence is the workflow defined in vendor-check, one of the skills in Anthropic's Legal Productivity Plugin.